After watching Claude Code run several inline shell scripts, the kind passed to a shell with `-c`, a cautious systems administrator wants more of them brought to her attention. She worries about scripts Claude Code can't check, even when no delete command appears in them by name.

Setting `CLAUDE_CODE_STRICT_INLINE_SHELL_RM_PROMPT` to `1` makes Claude Code flag more of the `-c` scripts it can't check, including ones that name neither `rm` nor `rmdir`. It belongs in the environment that launches Claude Code, not in the `env` block of a settings file:

```bash
export CLAUDE_CODE_STRICT_INLINE_SHELL_RM_PROMPT=1
claude
```

Two conditions apply. She needs Claude Code v2.1.299 or later, and the variable does nothing while `CLAUDE_CODE_DISABLE_INLINE_SHELL_RM_PROMPT` is `1`, so she checks that her shell profile doesn't set that one.